**More searches than `max_uses` after resuming with a token. Bug?**

*We use Resumable Messages (beta) with Claude's web search tool and `max_uses` set to 5. One turn we resumed with a resumption token made more than five searches in total.*

That is expected behavior. The `max_uses` parameter normally limits the number of web searches in a single turn. When you resume a turn with a resumption token, however, the limit applies to each request separately rather than to the turn as a whole. The total across those requests can therefore go above the value you set, 5 in your case. With Resumable Messages, which are in beta, read `max_uses` as a per-request cap for token-resumed turns and don't rely on it to bound the turn's total number of searches.